`/v1/sessions` is where Claude Managed Agents exposes the Session concept. A Session is an interaction with an agent that keeps state. It brings together three inputs: the ID of an agent that was created beforehand, an environment (the template for provisioning containers), and initial instructions. What comes out of it is an event stream. Because the agent is referenced by ID, a Session cannot be started until that agent has been created at `/v1/agents`.